**Reference card: one iteration of a Claude Fable 5.1 batching loop in Python**

Each pass through the loop has four jobs: call the model, store its turn, answer its tool calls, and add the reminder. The code assumes `client = anthropic.Anthropic()`, `tools: list[BetaToolParam]` and `messages: list[BetaMessageParam]`, with the types imported from `anthropic.types.beta`. `run_tool` is your own function returning output text and a failure flag, and `BATCH_NUDGE` is the sentence "First privately list what you need next; then request every item that doesn't depend on another's result in this one response."

```python
while True:
    response = client.beta.messages.create(
        model="claude-fable-5-1",
        max_tokens=16000,
        betas=["mid-conversation-system-clear-at-2026-08-21"],
        tools=tools,
        messages=messages,
    )
    messages.append({"role": "assistant", "content": response.content})
    if response.stop_reason != "tool_use":
        break
    tool_results: list[BetaToolResultBlockParam] = []
    for block in response.content:
        if block.type == "tool_use":
            output, failed = run_tool(block)
            result: BetaToolResultBlockParam = {
                "type": "tool_result",
                "tool_use_id": block.id,
                "content": output,
            }
            if failed:
                result["is_error"] = True
            tool_results.append(result)
    messages.append({"role": "user", "content": tool_results})
    messages.append(
        {"role": "system", "content": BATCH_NUDGE, "clear_at": "next_user_message"}
    )
```

**Call.** The `betas` value enables turn-scoped system messages, the beta feature behind the final `role: "system"` entry and its `clear_at` field.

**Store.** The assistant turn goes into the history unfiltered, thinking blocks included. Any `stop_reason` other than `"tool_use"` ends the loop.

**Answer.** A batched response can hold several `tool_use` blocks. Each one receives its own `tool_result`, and they all return in a single user message. A call that fails, such as a read of a missing file, sends an error message as `content` along with `"is_error": True`.

**Remind.** The user turn carries only tool results. The nudge follows as a separate system entry, added fresh on each pass while older copies stay untouched.